No API key is needed in Claude to give an agent an email inbox with this connector. Instead, the user authorizes it via OAuth, signing in with the identity they hold on the service's console, and creating that account at console.agentmail.to is free. The service is AgentMail, listed in the Claude marketplace as a connector that provides email inboxes for AI agents.